# Troubleshooting: a Set Up Slack Channel request fails in the Claude Tag API

This entry covers setup requests (Set Up Slack Channel) in the Claude Tag API beta, which only Claude Enterprise organizations can use.

**Symptom: `404` with no error code.** Open Slack and verify what the request itself confirms first. Is the channel part of the workspace? Has it been archived? Can Claude's Slack app see it? Is the app installed in the workspace, or on the Enterprise Grid if your organization owns the workspace through one?

When all four conditions hold, send an unfiltered list of your workspaces with the identical key and headers. A `200` points to an ID in the failed request that wasn't found, isn't your organization's, or belongs to an Enterprise Grid workspace that isn't set up yet. A second `404` means that the beta header is missing or the API isn't enabled for your organization. Anything else is an error to resolve first.

**Symptom: `409` with `slack_channel_set_up_settings_conflict`.** A `409` normally means that none of your changes were made. Setup is one of two exceptions: the request might have set the channel up, and in that case it returns this code. The second exception can arise on a channel shared across workspaces of an Enterprise Grid, where a change to the reply mode might have taken effect despite the `409`. Read the channel to check.

**Symptom: `429`.** Slack may have limited the channel lookup that the setup request performs, or your organization may be over one of the Claude Tag API rate limits. In both cases, wait the number of seconds in the `retry-after` header and resend.

**Symptom: `503`.** On a setup request this status carries no error code, and the channel might already be set up.